**Writing error handling for the connector request lookup. Anything endpoint-specific to catch?**

One code: `too_many_connector_requests`, which arrives with HTTP status 400. The Get Connector Request endpoint, `GET /v1/organizations/connector_requests/{directory_connector_id}`, reports it as the value of `error.details.error_code` in the response body, so inspect that field rather than relying on the status alone. A 400 from this endpoint can also come from a malformed `organization_id` value.

Beyond that specific code, the endpoint can return the Claude API's general HTTP errors like any other method. It is part of the Connectors API, which is in beta and limited to Claude Enterprise organizations.